**Q: Our backend is all Java. Is there an official way to call Claude from it, or do I have to write my own HTTP wrapper?**

You don't need to write your own wrapper. The Anthropic SDK for Java is a library that gives Java applications access to the Claude API. You add it to your project as the dependency `com.anthropic:anthropic-java`, create a client object, and send requests to Claude through Java classes such as `MessageCreateParams` and `Message`. It works on Java 8 and later, and it can be installed with either Gradle or Maven. Full documentation for the SDK is at platform.claude.com/docs/en/api/sdks/java.